# Design note: what a Claude for M365 store swap on Windows touches

When a Microsoft 365 update leaves the Claude for M365 add-in with empty storage, an IT administrator can swap the earlier store back in, working on the affected PC in a PowerShell session signed in as the user. The procedure has three properties.

**It can be reversed.** The earlier store is copied, so its own folders never change. The current store's folders are renamed instead of overwritten. Reversal has a cost: it removes the copies from the add-in, together with whatever the user created in them. The add-in also reads a single store at a time, so chats started since the update are hidden while the earlier store is in place.

**It covers IndexedDB only.** The add-in uses two kinds of browser storage. IndexedDB databases hold chat history, uploaded skills and other databases, and these return. Local storage holds settings, including the Instructions text and Outlook's Writing style text, and these do not return. Settings typed since the update survive, and older ones must be entered again by the user.

**It leaves Local Storage alone.** Copying the earlier Local Storage folder over the current one might look like a way to recover settings, but administrators should not do it. Local storage is a single database shared by the whole browser profile. The earlier folder therefore also contains the earlier sign-in, if one existed, and the data of every other address using that profile.

The remedy for settings is a copy the user keeps. Instructions are separate in every Office app, so the user opens **⋮ > Settings** in each one and pastes the text under **Instructions** into a document. In Outlook, the text under **Writing style** goes in too.